**Scope for the user preferences endpoint**

The Claude Compliance API user preferences endpoint, `GET /v1/compliance/organizations/{org_uuid}/user_preferences`, returns members' saved instructions for Claude. It is in beta and limited to Claude Enterprise organizations. The Compliance Access Key that calls it must carry the `read:compliance_user_data` scope. The `read:compliance_org_data` scope is not the one this endpoint checks, and a key without `read:compliance_user_data` receives 403 Forbidden.